**`Use the get_weather tool in your response.`**

`Use the get_weather tool in your response.` is an example of asking for a tool by name in a `user` message of the Claude Messages API. With `tool_choice` at `auto`, which works on every Claude model, the instruction steers Claude toward that tool without forcing the call:

```python
messages=[{
    "role": "user",
    "content": "What's the weather like in London? Use the get_weather tool in your response.",
}]
```

Claude might still answer without calling `get_weather`, so the code should look for a `tool_use` block, the block that holds a tool call, in the response.